"A quote without a source is not evidence." Acting on that rule, each verbatim quote in an element chart must be traceable through the companion CSV and the spreadsheet's hidden source column. Pin cites, whether column/line, page, deposition page:line, Bates or ¶, are left for the attorney to verify, and a cell lacking a producible cite becomes `needs-evidence` or `gap` instead of receiving an invented one. These instructions to Claude come from the `/claim-chart` skill in the litigation-legal plugin of Anthropic's claude-for-legal GitHub repository.